**Do the handoff notes Claude leaves between sessions need a strict template?**

No. Freeform text works well for general progress and context. Here is an example `progress.txt` from the third session of a multi-session Claude task:

```text
// Progress notes (progress.txt)
Session 3 progress:
- Fixed authentication token validation
- Updated user model to handle edge cases
- Next: investigate user_management test failures (test #2)
- Note: Do not remove tests as this could lead to missing functionality
```

Three kinds of content appear in it. Two lines record what the session accomplished, one names the next step and refers to a test by number, and the last is a standing reminder not to remove tests. Structured information such as test results belongs in a separate JSON file like `tests.json`.